**Q: Is there a shortened migration procedure for the replacement install when changing an MCP tunnel's certificate option, or do I create a new tunnel?**

Neither. In Claude Enterprise, you run the regular Helm setup or Docker Compose setup from beginning to end, treating the replacement as another install of the existing tunnel. Choose the new certificate option during that setup.

On Helm, also use the `gateway.replicaCount` that you picked to keep all installs at three tunnel clients (pods and hosts) or fewer. That value is `1` beside one default install, which has two. Use the second install's own name throughout, and work in its new directory so that the first install's files stay intact.